**Q: We have company-wide standards, plus extra conventions for individual repos and even for certain paths inside them. My understanding is that Qodo Skills can reflect layers like that. Correct?**

Yes. The coding rules used by the Qodo Skills plugin, which connects Claude Code to the Qodo platform, are scoped hierarchically across three levels: organization, repository, and path. These line up with the layers you describe: company-wide standards correspond to the organization level, per-repo conventions to the repository level, and conventions for particular locations in a codebase to the path level. Scope is one of two ways the rules are arranged. The other is severity, where a rule is ERROR (mandatory), WARNING (recommended), or RECOMMENDATION (optional).